**Workflow review: a multi-step Claude task with one read-through at the end**

*Workflow under review.* An analyst asks Claude to gather material, analyze it, and write a recommendation, then skims the finished report once.

*Why it needs attention.* Whether Claude is right becomes a pressing question as tasks get bigger and more complex. Anthropic's Education Report "How people check Claude's work," based on interviews with 129 Claude Academy participants, calls this concern with the accuracy and relevance of AI's outputs discernment and counts it among the most critical aspects of AI fluency. It can happen outside the AI tool, which makes it harder to study directly.

*Comment 1: review comes too late.* Some participants who had once missed a Claude error began placing approval gates at each step of a multi-step task instead of reviewing only at the end.

*Comment 2: the recommendation shows no evidence.* Another adopted practice was requiring Claude to quote its source text before giving a recommendation or analysis.

*Comment 3: the work has no second checker.* Some participants ran several AI agents at once, one producing and others checking different parts. Ten accounts described a second AI checking the first one's output on nuanced knowledge work.

*Comment 4: the final check is not repeatable.* The report's sample prompt has Claude deliver a QA check as a skill instead of text in the chat. That skill accepts a draft as pasted text, a file, or a doc link, works through every question in order, and quotes the exact lines that decide each one. Its questions target wrong facts or numbers, reasoning or claims the author couldn't defend if challenged, context the reader needs but lacks, and a tone that won't land with the audience.